**Q: If I fork a session in the Claude Agent SDK, does that mess with the original conversation?**

No. A session is the conversation history the SDK accumulates: prompts, tool calls, tool results and responses. Forking creates a brand-new session that begins with a copy of that history and diverges from there. The fork receives its own session ID, while the original keeps its ID and its history exactly as they were.

You end up holding two independent sessions, and you can resume each one separately by passing its ID to `resume`. To fork, set `fork_session=True` (Python) or `forkSession: true` (TypeScript) together with `resume`. Only the conversation is branched, so file edits made by a forked agent are still real changes on disk.